A city parking authority has a large codebase: a C# permit portal and a Go enforcement backend, both talking to Claude. Its lead wants to know which folders to open first when hunting for fixed labels that the upgraded libraries no longer define.

The beta resource code is the place to start. C# SDK v13 and Go SDK v2, which use Claude API version `2026-10-21`, removed the single-member enums of required fields, and nearly all of those were the `Type` of a beta resource. The list is Agents, Deployments, Deployment Runs, Dreams, Environments, Memory Stores, Sessions, User Profiles, and Vaults, found under `Anthropic.Models.Beta` in C# and `client.Beta` in Go. These fields now follow the pattern `TextBlockParam.Type` already used. In C# the property is a `JsonElement` that the constructor fills in, and in Go the field takes a type from the `shared/constant` package.